# Worked example: which parts of a deploy accrue runtime?

Consider a Claude Managed Agents session (beta, header `managed-agents-2026-04-01`) created with `async_tools` set to `{"type": "enabled"}`. Async tools let the agent keep working while tool calls run, and it makes those calls from short scripts that it writes. Here is one possible event order for a custom `deploy` tool that your client executes, where `E1` is the ID of the call's event:

```text
agent.custom_tool_use      E1, deploy
session.status_idle        requires_action, event_ids: [E1]
session.status_running
user.message               "While that runs, draft the release note."
agent.message              the draft
session.status_idle        requires_action, event_ids: [E1]
```

**Starting the work.** The client launches the deploy on the first line, the call's own event. Both idle events name `E1`, and a client that ran whatever they listed would deploy twice.

**The idle stretches.** Only your tool is working and the session is idle, so the waiting call adds no runtime.

**The message.** Nothing requires holding it until `E1` has an answer. A thread can leave `requires_action` for `running` with calls still open, after some of your answers or without any input from you. Runtime accrues from the moment the session is `running`.

**The model requests.** Each one carries, as input tokens, the definitions of two server-provided tools: one starts scripts and the other waits. Any output from a script can lead to another request in which the agent reads it.

Two variations change the count. If the agent is only waiting on a script or on a call that the server runs, that wait is `running` time and accrues runtime. If a refusal or an error stops the agent, runtime continues for as long as its open scripts work, and it can accrue even while the server has them paused.